`user.message` is the wrong companion for a `user.define_outcome` kickoff in Claude Managed Agents (beta). The outcome event, which sets a rubric-graded goal, starts the agent as soon as it is received, and its `description` supplies the task, so a kickoff message should not be sent as well. One case differs: a generally worded outcome like "fixes the reported bug" needs the bug report itself, which is delivered as a `user.message`.